**Do the computer-control tool calls in the Claude Messages API each have a different structure, or is there a common layout I can parse?**

They share one layout. The Messages API groups its mouse and keyboard actions into a toolset named `computer`, and each call to one of them is a tool use block. `ComputerDoubleClickToolUseBlock`, `ComputerHoldKeyToolUseBlock`, `ComputerKeyToolUseBlock` and `ComputerLeftClickDragToolUseBlock` all carry six fields:

- `type`, which is `"tool_use"` (also the default)
- `id`, a string matching the pattern `^[a-zA-Z0-9_-]+$`
- `caller`, of type `ToolUseCaller`
- `input`, whose type depends on the action
- `name`, the action, such as `"key"` or `"hold_key"`
- `toolset_name`, which is `"computer"`

Only `name` and the type of `input` differ between these four block definitions.